**My team already has the historical numbers pulled into a file. Can Task 2 of Anthropic's initiating-coverage skill start from that, as I'm expecting?**

It can. Before starting Task 2, Financial Modeling, the initiating-coverage skill in Anthropic's financial-services repository has Claude select one of two approaches. Yours is Option B, in which the user provides pre-extracted financials. The check is that the file was received and contains 3-5 years of income statement, cash flow and balance sheet data.

Option A, which the skill labels the most common, has Claude extract 3-5 years of data from a 10-K or financial statements. On that route, the skill requires pulling all line items from the three financial statements, and it forbids skipping the extraction when it is needed.